**`id` and `plugin_id` in a Plugin version**

The `id` field in a Create Plugin Version response (`POST /v1/organizations/plugins/{plugin_id}/versions`) identifies the new version, while `plugin_id` identifies the Plugin it belongs to. In an example response, the version's ID starts with `pluginver_` and the Plugin's ID with `plugin_`:

```json
{
  "id": "pluginver_01KaZmQpRsTuVwXyZ2b4c6d8",
  "plugin_id": "plugin_01JyHfbRkZvD1gW7oTqXc3Ne"
}
```

The other fields are omitted above. The Plugins API serves Claude Enterprise organizations only, excluding Claude Platform (Claude Console) organizations and organizations with HIPAA readiness enabled.